**Allow the request and rejected file frames (Inference hooks)**

**Allow the request** is a failure handling choice for Inference hooks in Claude Enterprise organizations: when a webhook failure occurs, the request goes ahead without a verdict. A file frame (file checks are in beta) that the AI security server rejects is such a failure, and answering with HTTP `413` is no exception. The uploaded file then proceeds uninspected. Unless the organization is in shadow mode, each of these failures also counts toward the circuit breaker, and a tripped breaker halts prompt checks as well.